**Round-0 diagnostic: timing and signals**

"Round-0 diagnostic" names the profiling step in an eval-driven search for a cheaper Claude configuration at equal or better quality. That search explores a grid whose rows are model tiers and whose columns are effort levels, with each tier-and-effort pair called a cell. The diagnostic happens before any money goes into the grid. It collects three signals about the workload: the share of tokens that are output tokens, the number of turns each task takes, and how sensitive the workload is to a change in effort.